**Q: I'm new to regex. Claude's response has its reasoning between planning tags, spread over many lines. How does Anthropic's synthetic test data notebook pull that part out?**

The Claude Cookbook recipe "Generate synthetic test data for your prompt template" (published August 16, 2024) does it in Python with one search on `result`, the response text:

```python
import re

planning_match = re.search(r"<planning>(.*?)</planning>", result, re.DOTALL)
if planning_match and not planning_text:
    planning_text = "<planning>\n" + planning_match.group(1).strip() + "\n</planning>"
```

The `re.DOTALL` flag lets the dot match line breaks, so a multi-line plan is captured whole. `group(1)` holds only the text between the tags, and `.strip()` trims the whitespace around it. The code then puts `<planning>` and `</planning>` back on their own lines, so `planning_text` is a complete tagged block. The save happens only when `planning_text` is still empty.